An engineering manager at a karaoke-app studio designs a quarterly scorecard for the company's Claude rollout: how often staff mark answers good or bad, how much merged code Claude helped write, an automatic usage summary, and questions asked from team chat. The developer assigned to fill it finds all four inputs unavailable.

The studio runs Claude Enterprise with customer-managed encryption keys (CMEK), which encrypt its Claude data under its own key. In that setup:

- Response ratings are off, so members can't give thumbs up or thumbs down.
- Claude Code contribution metrics from GitHub (beta) and Claude smart reports are off regardless of the organization's settings.
- Claude in Slack is off, and Claude declines requests even if an admin turns the product on.

The scorecard needs measures that don't depend on these features.